One of the servers running a game studio's Claude Code sessions crashed halfway through a refactor. The session came back on another server, but Claude now tries to open files at paths from its earlier notes, and those paths no longer exist.

The studio uses a Claude Code self-hosted environment, a public beta feature on Team and Enterprise plans in which runners inside the company's network execute cloud sessions. When a runner dies mid-session, the server requeues the session and another runner picks it up. The new runner derives the checkout path from its own `--base-dir` and `--capacity`. If either value differs from the first runner's, the working directory changes, and absolute paths recorded earlier in edits, tool calls or notes point at a missing location.

The studio's administrator should compare both flags across the fleet and set the same explicit values on every runner.